**Q: I like to architect things properly, so my plan for the agent-sdk-workshop's Freeform breakout is to map out every tool and sub-agent before running anything. Sensible?**

The suggested approach is the opposite. For the Freeform ("Build Your Own") breakout in Anthropic's agent-sdk-workshop, start minimal instead of designing everything up front. Open `config.py`, which begins as commented-out stubs and an empty system prompt, and uncomment a single tool category. Write a prompt of three sentences. Then run it from the repo root:

```bash
./workshop breakout freeform
```

The rest of your design can come afterward, in small steps: add one tool category, one sub-agent or one paragraph of prompt, and run again each time.